Mei is moving a colleague's one-off terminal command into the internal HTTP client at her university's IT office, and she has to fill in the version header for the call that reads an organization's enforced settings. That call is `GET /v1/compliance/organizations/{organization_id}/settings`, the Get effective organization settings endpoint of Anthropic's Compliance API. It takes an `anthropic-version` header, a string, and the example request sets it to `2026-10-21`:

```bash
curl https://api.anthropic.com/v1/compliance/organizations/$ORGANIZATION_ID/settings \
    -H 'anthropic-version: 2026-10-21' \
    -H "Authorization: Bearer $ANTHROPIC_COMPLIANCE_API_KEY"
```

To match this request, Mei has her client send `anthropic-version: 2026-10-21` next to the bearer token, and she places the organization's UUID where `{organization_id}` appears in the path.